Marcus handles identity and logins for a university's research computing group. His director has approved giving every agent in Claude Tag a separate, short-lived credential, and Marcus needs to find where the setup begins.

The feature is Workload Authorization Grant (WAG), an open standard built on OAuth that replaces a shared API key with a short-lived credential for each agent. To start, Marcus connects the university's OAuth authorization server in Claude Tag, at this location:

Admin settings > Claude Tag > Federated agent access

WAG is in public beta for Claude Tag, as Anthropic announced on December 8, 2026. Claude Managed Agents is a different case: there WAG is in private beta, and access has to be requested. Once each agent has its own credential, the group can trace it across university systems and cut it off individually.